**Is there a single rule for what omitting `version` means in the Anthropic Terraform provider?**

No, it depends on the resource, and two common cases go in opposite directions. An agent that lists a skill in its `skills` argument without a `version` uses the skill's latest version. An `anthropic_beta_deployment` whose `agent` argument has no `version` stays on its version when the agent gets a new one.

So a newly published skill version reaches the agent with no change to the `skills` entry, while a new agent version doesn't reach such a deployment. To make the deployment follow, reference the agent's `version` attribute:

```hcl
agent = { agent = { id = anthropic_beta_agent.reporter.id, version = anthropic_beta_agent.reporter.version } }
```